**Q: My advisor model's output isn't redacted, so where do I find its reasoning? I'd like to see how it reached its recommendation.**

You won't find it, because it isn't delivered. In Claude Managed Agents (beta header `managed-agents-2026-04-01`), the advisor is the more capable model in the `multiagent` roster that the working model consults mid-turn. Anthropic's policy decides per advisor model whether its output is readable or redacted, and under both outcomes the advisor's own reasoning is never delivered. Only its final text is. With a readable advisor model, you see that final text in the delivery event. With a redacted one, you see `{"type": "redacted"}` placeholder blocks while the working model reads the final text in full. Picking a readable model gets you the advice itself and never the reasoning behind it.